**Recorded answers and message placement for Claude Code mods**

When Claude Code writes mods in a session and asks to switch them on, the user's reply is recorded; that record arrived in version 2.1.318. A separate change in that version concerns where a mod's attached text ends up. It used to be sent as a system message and now remains part of the user's turn. This applies to whatever the mod attaches at `prompt.submit`.